**My Messages API call lists a Skill in `container.skills`, but I left out the code execution tool since I'm not asking Claude to write code. Is that fine?**

No, the code execution tool has to be in the request. Agent Skills run inside that tool's container, so the Messages API needs it whenever you use a Skill, whatever the task looks like. A complete setup has two parts. First, list every Skill you want in `container.skills`, giving each entry its `type` and its `skill_id`. Second, include the code execution tool in the same request. This setup is specific to the Messages API: usage differs by product, and Managed Agents attaches skills another way.